Finding the pull requests that are waiting on a particular person, and the threads that person has already answered, depends on three details in the daily-brief quickstart from anthropics/claude-quickstarts: a name, a Slack user ID and a GitHub login. The scheduled agent is also told what the person acts on, namely reviews and decisions waiting on them, incidents and their follow-ups, and people who are blocked. Both sets of information sit under the Reader heading of the quickstart's example preferences file.